Subscribers on Claude's Pro, Max, Ultra, and Team plans draw down their limits more quickly when they use higher-priced models, according to Anthropic. Speed also differs by model, and Anthropic described it with three relative labels on November 12, 2026. "Moderate" applied to two models, Claude Fable 5.2 and Claude Opus 5.5. "Fast" was the label for Claude Sonnet 5.5, while "Fastest" went to Claude Haiku 5.5.